Anthropic's deck-refresh skill warns that one number can be written several ways in a deck, and that a simple find-replace misses the forms that look different. It groups the variants into four kinds, using an illustrative figure. Scale variants include `$485M`, `$0.485B` and `$485,000,000`. Precision variants include `$485.0M` and `~$485M`. Unit-style variants include `$485MM`, `$485 million` and `485M`. Embedded variants sit inside sentences, as in "revenue grew to $485M", or in axis labels. Claude is told to find every instance.